`stop_reason.type` on a `session.status_idle` event tells a client why a self-hosted Claude Managed Agents session went idle. The value `requires_action` says that the session has paused for a tool call. For a custom tool call, and for a request to confirm a tool call, nothing but your code can give the answer that ends the pause. The same value also appears when no worker has taken a call to a worker-run tool such as `bash` for about 3 minutes, and in that case your code has nothing to answer.